**`--profile` in the `ant` CLI**

`--profile` is a global flag of `ant`, the command-line tool for the Claude API. It names the profile to use for the command it is attached to. With the latest version of `ant`, the flag takes precedence over two environment variables, `ANTHROPIC_API_KEY` and `ANTHROPIC_AUTH_TOKEN`, so the named profile is used even when either of them is set in the shell.